# Troubleshooting: a telemetry destination stopped receiving data

**Symptom.** A collector registered as a telemetry destination (an endpoint to which the organization's telemetry is sent) has gone quiet.

**Where to look.** Claude's Compliance API feed, `GET /v1/compliance/activities`, records what happened to each destination. Match events on `telemetry_destination_id`, a tagged ID such as `"tdst_01HX..."`.

**Cause 1: it was disabled automatically.** A `platform_telemetry_destination_auto_disabled` activity means deliveries failed and the destination was switched off. Nothing more is sent until an administrator enables it again, so repairing the collector alone does not restore the flow. The `trigger` field explains why:

- `"sustained_failure"`: deliveries kept failing for longer than Anthropic allows.
- `"invalid_address"`: deliveries failed for that long, and in addition the hostname does not resolve to a public address. Check what the hostname resolves to.
- `"redirect"`: the endpoint replied with an HTTP redirect. Check how the endpoint responds at the configured URL.
- `"unspecified"`: none of the named reasons is given.

**Cause 2: it was deleted.** A `platform_telemetry_destination_deleted` activity carrying the same `telemetry_destination_id` shows that the destination no longer exists.

**Cause 3: its configuration changed.** Look for `platform_telemetry_destination_updated`. This type includes changes of state as well as changes of workspace scope, whether the scope type changed or the list changed through an update's `workspace_ids`. If only one workspace's data is missing, search the workspace_removed and workspace_added activities too, because workspaces that an update took off or put on the list are recorded there as well. Read them against the list type: an added workspace starts sending spans to an `"include"` destination but stops sending them to an `"exclude"` one.